**What can I do with a Claude Tag bundle's domains from TypeScript?**

*I'm new to the organization side of Anthropic's TypeScript SDK. Where do the domain calls for a Claude Tag bundle live, and which operations are there?*

They live in a beta namespace, `client.beta.organization.claudeTag.bundles.domains`, where `client` is your SDK client. Domains are a sub-resource of a bundle, and the namespace gives you five methods:

- `create` adds a domain to a bundle.
- `retrieve` fetches one domain.
- `update` changes an existing domain.
- `list` returns a bundle's domains.
- `delete` removes a domain.

All five send requests to paths that begin with /v1/organizations/claude_tag/bundles/{bundle_id}/domains. Keep the `beta` and `organization` segments when you type the namespace, because these Claude Tag methods sit under both.